**I streamed the runner, so what makes the tool inputs stream?**

*First week with the Claude API in Python. My report generator uses the tool runner, and Claude passes it a very long argument. I'd like that argument to arrive gradually. Is one flag enough?*

Two settings are involved. The tool runner, the beta SDK helper that executes your tool functions between Claude's turns, streams when you pass `stream=True` to `client.beta.messages.tool_runner(...)`. The tool declaration then needs `eager_input_streaming=True`, which makes its input stream as Claude generates it.

```python
@beta_tool(eager_input_streaming=True)
def save_report(title: str, body: str) -> str:
    """Save a report."""
    ...
```

Register that function with a runner created by `client.beta.messages.tool_runner(..., stream=True)`. Eager streaming also means that the server no longer validates this tool's input.